**Q: I've been shipping software for fifteen years by reading the design and then writing the code. What does planning first in Claude Code actually fix?**

It fixes the timing of review. In the traditional workflow, the details of how a change will be made, including which files and which tests, stay in your head or at best in a ticket comment, so nobody else can review them. A reviewer's first look is the finished diff, and rework is slow by then. Claude Academy's AI-native SDLC playbook has work begin in Claude Code plan mode, where Claude reads the codebase without altering it and produces a written plan. You correct that plan before code is written, and the approved version is committed as `plan.md` for later stages to check against.